# Sessions on the Claude web app

Logging in at claude.ai creates a session, the period during which you remain logged in to your Claude account. A new session has a duration of 28 days. This figure determines how long you stay logged in if you are inactive on the web app.

Activity moves the end date forward. When you take any action on claude.ai, and reloading the page counts as one, the session is refreshed automatically. The refresh happens every hour, and it sets the session to last 28 days from that point in time. The 28 days are therefore not a fixed deadline counted from your original login. For someone who keeps using claude.ai, the period keeps restarting.

A session can also be ended on purpose. Logging out of all active sessions, from Settings > Account on the web version of Claude, signs you out immediately with no wait for the 28 days to run out. Its reach is wider than the web app. It covers all devices where you were logged in, including web browsers, mobile devices, desktop applications, Claude Code, and Claude in your tools, of which Claude in Chrome and Claude in Slack are two examples.

Regaining access afterward requires authenticating again on any device that you want to use. Two methods are available for this: Google login, or a login link sent to your email address.